The character chat in a fantasy game sends the same long world guide at the start of every request. The developer has heard that Claude Platform can reuse the repeated part, but he suspects that reuse means the guide and player messages get saved somewhere.

The feature is prompt caching in the Claude Messages API (`/v1/messages`), and it does not store prompts or Claude's outputs. It holds two things in memory: KV cache representations and cryptographic hashes. These last for the cache's time to live (TTL) and are promptly deleted after expiry.

Prompt caching is rated a full "Yes" for zero data retention (ZDR, both Legacy ZDR and Enterprise Frontier Safeguards ZDR) and for HIPAA readiness. For Legacy ZDR, that rating applies to a Covered Model, which otherwise requires 30-day retention, only when the organization qualifies to use that model under Legacy ZDR.